**`BetaMCPToolResultContentParam` (Claude Platform, beta Messages API)**

`BetaMCPToolResultContentParam` is a union in the beta Messages API: either a `BetaTextBlockParam` or a `BetaMCPToolResultImageBlockParam`. The second member is an image from an MCP tool's result, sent back from an earlier response. Its `type` is `"image"`. Its `source` is a `BetaBase64ImageSource`, which carries the media type and base64 data. Its `transformations` field is optional and nullable, and it configures the transformations that the server applies to the image before the model observes it.

```
BetaMCPToolResultImageBlockParam object
  type: "image"
  source: BetaBase64ImageSource
  transformations: optional BetaImageTransformationsParam or null
```